Jonah sells handmade climbing chalk bags and has no idea which people online actually talk about bouldering gear. He wants to see who posts on the subject and judge them himself, then note the few he might contact.

Hermoso Creators & Affiliates, available in the Claude marketplace, is built to let a brand find creators who post about its niche. Its listing says the creators come back listed alphabetically with their public counts and no rating. Because the order is alphabetical and no score is attached, a creator's position says nothing about quality, and Jonah does his own weighing from the public numbers. The plugin also lets him keep a shortlist, so he can record the creators he likes. The search itself is handled by the plugin's find-creators skill.